An event-ticketing company wants its agents to stop stalling during slow seat-map lookups. It has two candidates on Claude Managed Agents: a refund helper whose client has been in production for a while, and a venue-planning assistant with no client code yet.

Async tools, which let an agent keep working and replying while tool calls run, suit the venue planner. New sessions and new deployments are where to turn them on, by passing `async_tools={"type": "enabled"}` at creation. The refund helper should stay as it is: async tools change how the client must answer tool calls, and its client was written for an agent that waits.

Even for the new project, the developer checks some exceptions first. Async tools stay off on Amazon Bedrock, on a model that doesn't support them, on a self-hosted Claude Managed Agents server, and when all work must stop while a person decides. They can also add runtime and token cost.